# Handoff memo: Admin API keys you are inheriting

Tomás, you now look after two programs that manage our Claude organizations. Each holds an Admin API key, which manages an organization and can't call Claude. Both keys are due for replacement.

**The common routine.** Whichever kind you handle, the order is create, switch, delete. Make the new key, move the program onto it and check its calls, then remove the old key. The kind of key decides only how the new one is made and where the old one is removed.

**Workspace job.** This program runs against our Claude Console organization with a Console Admin API key. Once its successor is in service, delete the old key on the Admin keys page of the Claude Console, https://platform.claude.com/keys/admin-keys.

**Groups job.** This one uses an Enterprise Admin API key. Don't wait for that key to run out, because this kind has no expiration date. Retiring it means replacing it and then deleting it on the API settings page in claude.ai.

The groups key needs extra care, because it reads our other organizations as well as our own. A new key made in claude.ai would be limited to the organization where it is created. Check two things about our parent organization:

1. Is it enrolled in Centralized Management?
2. Does it include a Claude Enterprise organization?

With two yes answers, the cross-organization replacement is created on the API keys page of admin.claude.com, under **Identity and access**. A key with group scopes only can be created by a parent organization owner or admin, while Compliance API scopes require the owner. If either answer is no, create one key in each organization instead.